**I'm fairly new to Terraform and reading our limits through Anthropic's provider with `anthropic_workspace_rate_limits`. I assumed that if `source` shows `organization`, somebody set an override on our workspace that happens to match the org's number. Have I got that right?**

No. In that data source, `items.limits.source.organization` (always `organization`) means the opposite: the workspace has no override stored for that limiter type, so the organization's value applies, and `value` equals `org_limit`. These inherited entries appear only when `include_inherited` is `true`. Without it, the data source lists just the limiter types that have a workspace-level override.

```hcl
data "anthropic_workspace_rate_limits" "example" {
  workspace_id      = var.workspace_id
  include_inherited = true
}
```